`xhigh` and `max` are the top two levels of the effort parameter on Claude Platform, available on most models that support effort. `xhigh` extends capability for long-horizon work, typically agentic and coding tasks that run over 30 minutes with token budgets in the millions. `max` delivers absolute maximum capability, and the output token limit is its only constraint on spending. It is meant for tasks that need the deepest possible reasoning.